A supervising partner is deciding whether his team may use Claude with the firm's eDiscovery platform. His worry is practical: could a loosely worded request remove a file or generate a production without any person agreeing to it?

The Epiq Discover listing in the Claude marketplace addresses this by classing four of its tools as destructive and stating that they require human approval. The four are:

- `create_project`
- `run_document_action`
- `create_production`
- `delete_file`

The category covers more than deletion, since creating a project and creating a production are on the list along with running a document action. If an associate's request leads to `delete_file` or `create_production`, a human has to approve it. Calls to the Epiq Discover tools also run as the authenticated user, with results scoped to that user's permissions.